**Responses vary in shape, and reasoning has to survive the round trip**

One reply from a Claude API agent may open with reasoning, the next with a tool call, and a third may be mostly text. The reasoning also has to go back to the API unchanged after a tool runs, and it stays tied to the conversation that preceded it. These three pressures map onto the three habits of a tool loop with thinking: variable shape calls for reading blocks by `type`, the round trip calls for sending each response back whole, and the tie to earlier content calls for only adding to the `messages` history.